The iMessage plugin for Claude Code needs two setup steps after installation. First, the user opens macOS System Settings and grants Full Disk Access to their terminal. Second, the user runs the plugin's guided setup command:

```
/imessage:configure
```

When configuration is finished, the user sends an iMessage to themselves, and that message starts the chat with Claude in Messages.app.